**Should Claude write the check or run one?**

Form validation is a deterministic operation, and work of that kind is better shipped as finished code than left for Claude to generate. Even though Claude could write such a script, a ready one removes the code generation step and keeps behavior consistent from one use to the next. So the author of an Agent Skill writes the validator in advance and includes it in the Skill's directory, under a name like `validate_form.py`.